**Planning an effort sweep for Claude Fable 5.1**

On Claude Fable 5.1, effort is the main control for balancing intelligence against latency and cost. Five levels exist: `low`, `medium`, `high`, `xhigh` and `max`, with `high` as the default. An effort sweep means running the same evaluation set at each level and comparing the results. A sound sweep begins at `high` and then tests the other four levels against your own evals.

Teams that already swept Claude Fable 5 should repeat the exercise. A level's name does not stand for a fixed quantity of thinking from one model to the next, so a conclusion such as "we need `high` for this task" may not carry over from Claude Fable 5.

Some expectations help in reading the results. Claude Fable 5.1 improves on Claude Fable 5 across the effort levels, and the improvement is greatest at the higher settings. At `medium`, Claude Fable 5.1 produces results roughly equal to Claude Fable 5 while costing less. That makes `medium` or `low` worth adopting wherever your evals show that quality holds.

The bottom of the range also deserves a place in comparisons across model families. Running at `low`, Claude Fable 5.1 often competes with Claude Opus and Claude Sonnet models on cost per task and scores higher while doing so. Any workload that would otherwise go to a smaller model at a higher effort level should have Claude Fable 5.1 at `low` among its candidates.